**Is the extended thinking count in the Messages API an extra charge on top of output tokens, and do I need a beta header to see it?**

It is a breakdown, and no beta header is needed. On May 27, 2026, Messages API responses gained `usage.output_tokens_details.thinking_tokens`, which reported how many of the billed output tokens were extended thinking. Those tokens are part of the billed output total, so adding them on top would count them twice.

Streaming has one catch. The breakdown appeared only on the final `message_delta` event, so a streaming client had to read it from that event and would not find it on earlier ones.